`unsupported_region` and `storage_already_registered` are the two registration errors you can resolve yourself when the Admin API rejects a Google Cloud External Storage (Anthropic's record of a bucket) for Enterprise Frontier Safeguards (beta) customer-owned storage. Both appear in `error.details.error_code`.

| Code | Fix |
| --- | --- |
| `unsupported_region` | Choose `us-east5` or another region that **Connect storage** in the Claude Console lists. |
| `storage_already_registered` | Call `GET /v1/organizations/external_storage`, find the organization's existing record for the bucket, and continue with its `id`. |